**Whose organization holds the user profile, and is this production-ready?**

*I'm evaluating Claude Platform OAuth linked billing. I pictured the customer creating a profile on their side.*

It works the other way around. You create a user profile (`uprof_…`) in your own organization for each customer so that you can link them. Linking then creates a connection (`ocon_…`), the record that ties the customer's Claude organization to that profile. Store both IDs.

On readiness, Claude Platform OAuth is a Beta Service: prerelease software provided under your agreement with Anthropic, such as the Commercial Terms of Service, and the Service Specific Terms. Endpoints, parameters and behavior can change during the beta, and it might not be suitable for production use.